Claude Tag is Claude, Anthropic's AI model, added to a team's Slack workspace as a member. Being a member means Claude takes part in channels alongside the people on the team: after someone adds it to a channel, people there can tag it and it replies in the thread. Claude Tag works in direct messages, public channels and private channels within that Slack workspace.